**Organizations with restricted changes**

"Organizations with restricted changes" names a group of organizations that can't add plugins to a Claude Tag Bundle through the Claude Tag API. A Bundle gives Claude tools in Slack, and plugins extend it with components such as skills, hooks and MCP servers. The group includes organizations that store data outside the US. Removal deserves care in these organizations, since they might be unable to add any removed plugin back. The Claude Tag API itself is a beta limited to Claude Enterprise organizations.